**Porting a startup check to Python**

Kwame, a data analyst, borrows a snippet from a TypeScript colleague that confirms an agent's extras have loaded. The snippet reads `message.plugins`. His reporting agent uses the Python Claude Agent SDK, and he needs the matching form for that language.

Plugins, the local packages of skills, agents, hooks and MCP servers, appear in the system initialization message when they load successfully. In the Python Agent SDK, Kwame imports `SystemMessage`, tests the message with `isinstance` and the `"init"` subtype, and reads the values from `message.data` with `.get()`:

```python
import asyncio
from claude_agent_sdk import query, ClaudeAgentOptions, SystemMessage


async def main():
    async for message in query(
        prompt="Hello",
        options=ClaudeAgentOptions(
            plugins=[{"type": "local", "path": "./my-plugin"}]
        ),
    ):
        if isinstance(message, SystemMessage) and message.subtype == "init":
            print("Plugins:", message.data.get("plugins"))
            print("Skills:", message.data.get("skills"))
            print("Commands:", message.data.get("slash_commands"))


asyncio.run(main())
```

The three keys are `"plugins"`, `"skills"` and `"slash_commands"`.